The `user_location` object, accepted on the `web_search` entry in a Claude Managed Agents toolset, always has `"type": "approximate"` and offers four optional fields: `city`, `region`, `country` and `timezone`. At least one of the four must be present. `country` takes a 2-letter uppercase ISO 3166-1 code, and `timezone` takes an IANA name. This entry supplies only the country:

```json
{
  "type": "web_search",
  "name": "web_search",
  "enabled": true,
  "user_location": { "type": "approximate", "country": "US" }
}
```